# Questions and answers on chart coverage in the initiating-coverage skill

*How large is the chart set in Task 4?*
Task 4 (Chart Generation) of the equity-research initiating-coverage skill, in the anthropics/financial-services repository, sets a floor of 25 required charts and a ceiling of 35. The difference is a pool of 0 to 10 optional charts, which the skill suggests adding for greater visual density and storytelling.

*Which charts cover the market and competitors in the required set?*
Four draw on the market and competitive research from Task 1, the company research. Chart_15, Market Size Evolution, uses its Market Opportunity (TAM, total addressable market) material. Chart_16 Competitive Positioning, chart_17 Market Share and chart_18 Competitive Benchmarking all use its Competitive Landscape material.

*What can be added beyond the required 25?*
On customers and commercial performance, the options are chart_19 Customer Acquisition Trends, chart_20 Unit Economics Evolution and chart_24 Sales & Marketing Efficiency. On product and expansion, they are chart_21 Product Roadmap Timeline, chart_22 Geographic Expansion Map and chart_23 R&D Investment Trends. The remaining four are chart_25 Working Capital Trends, chart_26 Debt Maturity Schedule, chart_27 Ownership Structure and chart_35 Analyst Price Target Distribution.

*What global look does the script set?*
The Python header sets the style and palette for the whole script:

```python
plt.style.use('seaborn-v0_8-darkgrid')
sns.set_palette("husl")
```

It also defines `DPI = 300`, `FIGURE_WIDTH = 10` and `FIGURE_HEIGHT = 6`. Text sizes are `TITLE_FONT_SIZE = 14`, `AXIS_FONT_SIZE = 12` and `LABEL_FONT_SIZE = 10`.